Entering an AWS Organizations id in place of the Anthropic organization id produces an Enterprise Frontier Safeguards (EFS) storage stack whose IAM roles Anthropic cannot use. Every assume-role call must carry an external id built from the Anthropic organization id, and no other value works. A valid value is 1 to 128 lower-case letters, digits, ".", "_" and "-", beginning and finishing with a letter or digit; a lower-case hyphenated UUID fits. Copy it exactly as it was given into the CloudFormation parameter `OrganizationId`.